Halfway through building a signup form, a web designer closed her Cowork session for the day. The next afternoon she wants the work to resume without explaining again what was already built and decided.

The Cowork Memory plugin includes a skill named `do` for this situation. Its description calls it "the memory-aware task runner": it executes a task and uses memory for context. Here memory means the persistent record that Cowork Memory keeps across Cowork sessions, covering things like past decisions and file changes.

The skill is meant for requests phrased as action, including "do X", "implement Y", "fix Z" and "build this". It also covers resumed work, with phrases such as "continue working on" and "pick up where we left off". The designer can type that last phrase, or say "continue working on" followed by the signup form.